Cogent is a cybersecurity startup based in North America that describes itself as an applied AI lab. It builds agents on the Claude Platform to automate critical security tasks for Fortune 1000 enterprises. Anthropic's case study of the company on claude.com distinguishes it from many security tools, which concentrate on finding vulnerabilities, because Cogent concentrates on fixing them. Its agents automate investigation, prioritization and remediation across the full vulnerability lifecycle.